In regulated work, an agent usually starts with two things in place: a person who checks part or all of what it produces, and a prior agreement about the evidence that justifies shrinking that check to smaller samples. The business and risk teams are parties to the agreement. This is how most such agents launch according to Anthropic's forward deployed engineers, whose account appears in the December 7, 2026 article "How Anthropic's engineers turn ideas into AI agents."